**My cached conversation starts easy and turns hard. How do I change thinking depth midway?**

*We run long coding chats on the Claude API with a cached prompt. The early turns are small questions, and then around the middle the user brings a difficult refactor. One thinking depth for the whole chat doesn't fit.*

Use per-message effort. Claude's adaptive thinking decides for each request whether and how long to think, and effort is the main control over how often and how deeply it does so. Per-message effort is the feature meant for the case you describe, where the right depth changes partway through a cached conversation. It applies in either direction: when a chat moves from routine questions to a hard refactor, or when it drops back to routine work afterward.